Teams that launch a self-hosted Claude Managed Agents server by their own method, using neither the Compose stack nor the server Helm chart, take on a network rule that those two already apply. One opt-in port answers over plain HTTP with the values of stored credentials, and a single client should be able to reach it. That client is the egress gateway, the optional proxy between sandboxes and the internet. The port is 8410, the default for the server's egress gateway listener.